**Briefing: asking Claude from inside an artifact (beta)**

On November 30, 2026, Anthropic's Claude changelog announced a beta for the Artifacts feature of Claude. The entry, titled "Ask Claude from inside an artifact, now in beta," said that users could now ask Claude for changes without leaving the artifact they were working in.

**Purpose.** The beta is aimed at small tweaks. With the request typed inside the artifact itself, a minor change no longer means switching back to the chat.

**Accounts.** The changelog lists the account type as Individual. At the time of the announcement, the beta was rolling out to some Pro, Max, and Ultra accounts. Because the rollout covered only some of those accounts, being on one of the three plans did not guarantee access.

**Platforms.** Three places were named for the rollout:

- Claude on the web
- Claude Desktop
- mobile browsers

**Usage.** Requests made from inside an artifact count against the usage limits of the user's plan. The timing is earlier than a user might assume. In Anthropic's words, "Requests use your plan's usage limits as soon as you start typing." Someone watching their limits on a Pro, Max, or Ultra plan should therefore treat the first keystrokes of a request as the point at which usage begins.